**Long browsing sessions run fine at first, then fail on screenshots of the same size as before. Doesn't the API shrink oversized images for me?**

For browser toolset images it doesn't. The Claude API never downscales images returned in browser use tool (`browser_toolset_20260801`) results, so your executor has to resize screenshots before sending them. An `image` above your model's image size limits causes `invalid_request_error`.

The late failure fits a second rule: once a request holds more than 20 images, a stricter per-image limit applies. That count includes screenshots and `zoom` images in earlier results, not only the newest one. A size accepted early in a session can therefore be rejected after the conversation passes 20 images. If your requests will grow that far, resize screenshots to fit the stricter limit.